Your identity provider, not the server API key, is what admits you to the web console of a self-hosted Claude Managed Agents server; the console refuses the key. Take the address your applications already use for the API, for example `https://cma.example.com`, load `https://cma.example.com/` in a browser, and pick the button labeled **Continue with SSO**.